**We maintain a public open-source project and want a deep security scan on each pull request. Can we just add the Claude Security plugin to GitHub Actions?**

That job exists, but weigh two risks first. In GitHub Actions, the Claude Security plugin is the deep-scan layer for pull requests, running a multi-agent scan of the pull request's changes. Use it only in a repository where you trust everyone who can push, because anyone adding text or code to the branch can steer the scan, have it run that code, and send model requests on the job's credential. By default the job fails for pull requests from forks. In a public repository like yours, the review, job summary, or report artifact can disclose a live vulnerability. To keep findings private, scan in a Claude Code session instead.